In-house counsel who need to put a preservation notice in place, renew it, lift it, or see where holds stand can do all four with one skill in Anthropic's anthropics/claude-for-legal repository. The work includes drafting the notice in .docx format, keeping the `legal_hold` fields of `_log.yaml` current, and putting the next refresh on the calendar. That skill is `legal-hold`, invoked as `/legal-hold`, and it belongs to the Litigation Counsel plugin, `litigation-legal`.